# Reading `ui.render` messages in Claude Code mods

A Claude Code mod draws by way of its `ui.render` hook, which returns a tree of elements for a render site such as `Pane` or `ToolUse`. Two families of messages describe what went wrong with a drawing, and they call for different fixes.

The first family concerns the `key` prop. `<Input> needs a key` and `<Select> needs a key` appear in three situations: the element has no `key`, its `key` is empty, or its `key` isn't a string. A number such as `key: 3` falls in the third group. All three are solved by a non-empty string, and so is `<Button> needs a key`. A valid string is not sufficient if it is reused, though. `Input "size" is drawn twice; each takes its own key` tells the author that two `Input` elements both use `size`, and the first word of such a message identifies the kind of element to search for. Each of them needs a distinct `key`.

The second family reports an error raised during drawing itself:

```text
first-mod: ui.render (ToolUse) threw while drawn: <error>; the engine drew its own
```

The line gives the mod, the render site in parentheses, and the error. The error can come from two places: the tree that the hook returned, or the `props` that the hook passed to `next`, from which Claude Code then drew the site. `the engine drew its own` means the user sees Claude Code's usual content at that site. The author's task is to read the error and fix the offending value in the hook.

Before v2.1.289, the consequence was harsher when the error arose in a transcript row: the session ended with `Claude Code exited after an unrecoverable interface error`.